A railway timetable is wider than the window, and its "Download PDF" link lies far below. The developer of a commuter assistant had faked movement with repeated arrow-key presses.

Claude's browser use tool (`browser_toolset_20260801`) offers two proper ways to scroll. `scroll_to` takes an element reference, a tag like `[ref_2]` from `read_page` or `find`, and brings that element into view. It fits the link.

`scroll` acts at a viewport coordinate and needs a `scroll_direction` of `"up"`, `"down"`, `"left"` or `"right"`. Aimed at the table with `"right"`, it fits the hidden columns. The optional `scroll_amount` counts scroll-wheel notches from 1 to 10 and defaults to 3 when omitted.

The developer's own browser code carries out both calls. Since the API tells Claude the 1 to 10 range without enforcing it, that code should check the amount.